The default compaction trigger of 150,000 tokens on the Messages API lets a Claude Haiku 5.5 conversation grow past 100,000 prompt tokens before it is summarized. Prompts over 100,000 tokens on that model are billed at long context prices. Anthropic ran 45-request sessions that added 10,000 tokens with every user turn. At the default trigger, 15 of each session's 45 replies and all 3 compaction summaries had prompts over 100,000 tokens.